**Why does `spire-agent api fetch jwt` say `no identity issued`?**

You are preparing a SPIRE workload to call the Claude API through Workload Identity Federation. Before adding an Anthropic SDK, you try to fetch and decode its JWT-SVID (the signed token holding the workload's SPIFFE ID) to compare the claims with your federation rule:

```bash
spire-agent api fetch jwt \
  -audience https://api.anthropic.com \
  -socketPath /run/spire/sockets/agent.sock \
  -output json \
 | jq -r '.[0].svids[0].svid' \
 | jq -rR 'split(".")[1] | gsub("-";"+") | gsub("_";"/") | @base64d | fromjson'
```

**Cause.** The SPIFFE Workload API attests the process that calls it. An unattested host shell gets `no identity issued`, and this is the most frequent failure during verification.

**Fix on Kubernetes.** Run the command inside a pod that satisfies the registration entry's selectors and mounts the agent socket. `kubectl exec` is one way in.

**Fix on VMs and bare metal.** Run it as the user or process that matches the entry's `unix:` selectors.

**A second obstacle: no `-output` flag.** The first `jq` filter depends on `-output json`, which returns an array of two elements, the SVID response and the bundle response. A SPIRE version that lacks the flag prints a labeled block. Drop the flag and replace that filter with `awk '/^[[:space:]]*eyJ/{print $1; exit}'`, which pulls out the token line.

**Where the command is useful later.** For SDK languages other than Python and Go, the same fetch can supply the application's token. Obtain the JWT-SVID with `spire-agent api fetch jwt` or the runtime's Workload API client, write it to a file, and point `ANTHROPIC_IDENTITY_TOKEN_FILE` at that path.

On a SPIFFE implementation other than SPIRE, fetch the token with its own CLI or Workload API client and decode the payload in the same way.